Moving Claude Code and Claude Desktop from a first test to a managed rollout was the topic that Anthropic set for a government-focused session on January 20, 2027. The path was to apply to departments working on any of three platforms, namely Microsoft Foundry, Amazon Bedrock or Google Cloud's Agent Platform. Anthropic called the session a "practical walkthrough" and listed it as the webinar "Best Practices for Government: Expanding Claude Across Your Department".